Mobbin is a plugin listed in the Claude marketplace, at claude.com/marketplace/plugins/mobbin. Its listing describes it as giving an AI agent "600,000+ real app screens, and the skills to use them." That description names two things: a collection of more than 600,000 screens from real apps, and skills for working with that collection. The screen count is the figure stated in Mobbin's own marketplace listing.